# Worked Example: Scoring One Prompt Version for Claude

This example follows three test questions through the middle of a prompt evaluation workflow and ends with one number describing the prompt. The responses and scores are illustrative values from Claude Academy's course on building with the Claude API, not measurements of a particular Claude model.

**Producing responses.** Every test question is combined with the prompt template to form a full prompt, and each full prompt is sent to Claude. The arithmetic question turns into:

```
Please answer the user's question:
What's 2+2?
```

A possible reply is "2 + 2 = 4". The oatmeal question might draw cooking instructions, and the Moon question a distance.

**Grading.** A grader is the stage that rates the quality of each response. It considers two things together: the question that was originally asked and the answer Claude gave. Scores typically run from 1 to 10. A 10 means the answer is perfect, and anything lower signals that the response could be better.

| Question | Score | Reading |
|---|---|---|
| What's 2+2? | 10 | Perfect answer |
| How do I make oatmeal? | 4 | Needs improvement |
| How far away is the Moon? | 9 | Very good answer |

**Aggregating.** Averaging the scores over the whole dataset yields an objective measurement of this prompt version:

(10 + 4 + 9) ÷ 3 = 7.66

The figure 7.66 summarizes how the prompt performed across all three inputs. The per-question scores add detail that the average hides: the oatmeal response, at 4, is the one holding the result down, while the other two are at or near the top of the scale.